**Tool use with Claude**

Tool use is the Claude API feature that integrates external tools and functions directly into a model's responses. With it, a response can contain instructions for calling a tool or function, parameters included, in place of plain text. You define a JSON schema for each tool, and those schemas are the basis on which the model determines when to use a tool and how. The Anthropic Java SDK supports the feature and can derive a tool definition from a Java class.